**My understanding is that with Yardi Virtuoso in Claude, I wouldn't have to pull the data out of Yardi by hand before analyzing it. Is that right?**

That matches what the plugin's Claude marketplace listing claims. According to the listing, Yardi Virtuoso users can perform analysis without manual data extraction. It also says they can ask complex operational questions and explore strategic scenarios. All of this work, the listing states, is grounded in "accurate, enterprise-grade Yardi data." That phrase is the listing's own description of the data's quality, so it is best read as the claim made on the marketplace page for the plugin.